**I've worked with review tools for years, so let me check one thing about the Claude Security plugin: if an attack path involves a key or password, the patch reviewer points to where it is and doesn't print it. Correct?**

Correct. The patch review brief in the Claude Security plugin for Claude Code gives the instruction in one sentence: "Name a credential by its file and line, never by its value." When the reviewer has to refer to a credential, for example while describing an attack path in the numbered lines that end its reply and reach the user, it identifies the credential by the file that holds it and the line it is on. The value itself stays out of the reply.